**We pass three `--plugin-dir` flags to `claude -p` and one of them isn't loading. How do I tell which?**

Look at the `path` field in the error entry. In Claude Code's `stream-json` output, the `system/init` event has a `plugin_errors` array that lists plugin load-time errors, each with `plugin`, `type`, and `message`. When a `--plugin-dir` directory or archive itself fails to load, for example because the path is missing or the archive is invalid, its entry also includes `path`, the resolved absolute path. Match that value against your three `--plugin-dir` arguments to find the one that failed.

The `path` field on these error entries requires Claude Code v2.1.283 or later, so check your version if it isn't there.